"Summarization with Claude", a Claude Cookbook guide from August 2024, treats summarization as a very subjective topic. Different readers value different aspects of a summary, and the best version depends on the use case, the audience and the desired level of detail. The guide nonetheless holds that feasible ways exist to evaluate summaries and to feel comfortable with the results. It explores such approaches using ROUGE scores and custom methods in Promptfoo, the tool it uses to run its evaluations.